**Eval crashed near the end and I lost everything**

*So this hurt. My eval script for our Claude app gathers every graded result in a list and dumps it to a file when the loop ends. It died most of the way through and I have nothing. How do people usually avoid this?*

Write each result row to disk at the moment its case completes, and drop the single batch write at the end. A typical target is `results.jsonl`, a file holding one JSON object per case. With row-by-row writes, a crash in the middle of the run leaves every finished case safely on disk, and only the unfinished work is missing.